**Multiply or divide? I keep mixing up coordinate scaling for computer use.**

Multiply on the way to Claude and divide on the way back, with one stored factor. Claude's computer use tool returns coordinates in the pixel space of the full-display screenshots it was given, so a shrunken screenshot yields shrunken coordinates. In Python, where `capture_and_resize` and `perform_click` are your own functions:

```python
scaled_width = int(screen_width * scale)
scaled_height = int(screen_height * scale)
screenshot = capture_and_resize(scaled_width, scaled_height)

def execute_click(x, y):
    perform_click(x / scale, y / scale)
```

A 3840x2160 screen at `scale = 0.5` produces a 1920x1080 image, and a click at (600, 450) belongs at (1200, 900). Nothing else is required when the screen exceeds the model's image limit, because `computer_toolset_20260801` takes no display dimensions.